**Who decides how much Claude thinks? (Claude API)**

The amount of thinking can be left to Claude or set by hand. A developer who wants Claude to judge the timing and amount sends `{"type": "adaptive"}`. One who prefers manual extended thinking sends `{"type": "enabled"}` and supplies `budget_tokens`, which has a minimum of 1,024. Either way, the tokens spent on thinking are counted against `max_tokens`. Models differ in which `type` values they accept and in what they do when no setting is sent. Both settings belong to the Claude API's `thinking` parameter.